Dmitri administers a hobbyist woodworking forum where part of the site sits behind an "are you human?" challenge that he added to cut down on automated traffic. A member asks whether Anthropic's crawlers will try to get around it.

Anthropic states that its bots (ClaudeBot, Claude-User and Claude-SearchBot) respect anti-circumvention technologies. CAPTCHAs, the human-verification challenges Dmitri uses, are the example it gives: Anthropic will not attempt to bypass CAPTCHAs for the sites it crawls. He can pass that answer to the member.

The challenge is separate from an opt-out, though. Should Dmitri want the forum opted out of crawling by an Anthropic bot, that requires modifying the site's robots.txt file, for instance with `User-agent: ClaudeBot` followed by `Disallow: /` in the top-level directory of each subdomain concerned.